**`microsoftAuthDefaultAccount` in Claude Desktop**

`microsoftAuthDefaultAccount` is a Claude Desktop managed configuration key for Microsoft 365 sign-in with the Windows account. It arrived in v2.26454.0 on 2026-10-06 and is an enum that accepts `enabled` or `disabled`. MDM deployments set it by that name in a plist or the registry. The equivalent JSON, for local-file or bootstrap remote configuration, places it in the `authentication` object:

```json
{
  "authentication": {
    "microsoftAuthDefaultAccount": "<enabled|disabled>"
  }
}
```